**Three tokens for Zoom meeting bots**

Anthropic's knowledge-work-plugins repository on GitHub contains a Zoom plugin under `partner-built/zoom-plugin`. It is a Claude plugin for planning, building and debugging Zoom integrations. Its meeting-sdk skill includes a bot authentication reference that sorts out the credentials a bot uses to join a Zoom meeting: JWT signatures, ZAK tokens and OBF tokens.

According to that reference, Meeting SDK authentication involves three token types, and none of them is deprecated.

| Token | Purpose | Always required? |
|---|---|---|
| JWT signature | Initializes and authenticates the Meeting SDK | Yes |
| ZAK token (Zoom Access Key) | Authenticates as a Zoom user | No, situational |
| OBF token (On-Behalf-Of) | Joins external meetings with user attribution | No, listed as "required Feb 2026" |

The JWT signature is the foundation. JWT stands for JSON Web Token, and this token authenticates the application itself to use the Meeting SDK. It is generated server-side from two credentials, the SDK Client ID and the SDK Client Secret. Every Meeting SDK join needs one, whichever other token accompanies it.

A naming overlap causes trouble here. Zoom also had a JWT App Type, an app type for authenticating to the REST API. That app type is deprecated, having been migrated to Server-to-Server OAuth. The reference calls mixing up the two "the #1 source of confusion" and states that the deprecation of the JWT App Type does not affect the Meeting SDK. JWT signatures are still required for SDK authentication and are not deprecated.